**Worked example: compacting a conference-planning chat with Claude Fable 5.1**

An organizer has spent hours planning an event with an assistant built on Claude Fable 5.1. The application compacts on the client: its own code replaces the long transcript with a summary. Server-side compaction already specifies what a summary must keep, so the explicit instruction matters only for this do-it-yourself approach. It begins:

```text
Summarize the transcript inside <summary></summary> tags. Include relevant information in the summary such that this conversation will be continued by a new context window without needing to redo work or be reprovided with relevant constraints or context.
```

Six required items follow. Applied to this chat, they sort the material as follows.

1. **Problems and their handling.** The first venue was double-booked, so the date moved.
2. **Options raised, tried, or set aside, with reasons.** A two-day format was dropped because of speaker availability.
3. **Requests, decisions, agreements, exclusions, preferences, constraints, and boundaries, stated exactly.** "No sessions before 9:30" survives word for word.
4. **Current status.** The keynote is settled and the agenda is half drafted.
5. **Open, unresolved, promised, or expected items.** The assistant still owes a catering comparison.
6. **Hard-to-reconstruct details, kept exactly.** Names, numbers, dates, wording, links, and references, such as the headcount of 140, are copied unchanged.

The organizer's statements stay close to her own words. The assistant's long explanation of room layouts can shrink to the layout it recommended, provided nothing from the six items disappears. If completeness makes the summary longer, the instruction accepts that: "Be complete on these even at the cost of length; keep everything else concise."